**Q: Duvo's stack is all Claude, right? And how long did it take them to ship on the Agent SDK?**

A: Yes. Duvo, a startup whose AI agents run procurement and supply chain processes for retail and CPG companies, is built entirely on Claude. It orchestrates across workflows with the Claude Agent SDK, a collection of tools for building agents on top of Claude Code, and every API call runs under Anthropic's Zero Data Retention mode. On timing, Anthropic's case study reports that Duvo reached production deployment within days of adopting the Claude Agent SDK.